# Decision Guide: PulseAudio Problems with the Zoom Video SDK on Linux

This guide to symptoms and fixes follows the PulseAudio page in the video-sdk skill of the Zoom plugin for Claude (`partner-built/zoom-plugin` in the anthropics/knowledge-work-plugins repository). PulseAudio is the audio software used with the Zoom Video SDK for Linux, and `~/.config/zoomus.conf` is the Zoom configuration file created during setup.

**Checking the setup.** The plugin's verification commands report whether PulseAudio is running, list the audio devices (sinks and sources), and print the configuration file:

```bash
pulseaudio --check && echo "Running" || echo "Not running"
pactl list sinks short
pactl list sources short
cat ~/.config/zoomus.conf
```

**If PulseAudio is not starting,** end the existing instance, start a fresh one, and check the status:

```bash
pulseaudio --kill
pulseaudio --start
pulseaudio --check
```

**If the problem is "Permission denied",** add the current user to the `audio` group:

```bash
sudo usermod -aG audio $USER
```

The command is only part of this fix, because the user must then log out and log in again.

**If there is no audio in Docker,** the plugin's solution is a change in the application. It says to use virtual audio devices in the SDK instead of system audio.

| Symptom | Fix given by the Zoom plugin |
|---|---|
| PulseAudio not starting | Kill, start fresh, check status |
| Permission denied | Join the `audio` group, then log out and log in |
| No audio in Docker | Use the SDK's virtual audio devices |